**Two teammates are arguing over a fix, each pointing at a different transcript: one improved, one regressed. Who's right?**

Neither has made a case yet. When you adapt a Claude API harness to preserved thinking (Claude Fable 5.1 and Claude Haiku 5.5 are among the models that have it), the decision to keep or revert a fix is made on the slice, the full set of conversations you replay for measurement. One conversation's swing, up or down, never justifies either choice. After the history edits on the first-break request pairs are cleared, replay the same slice, then compare the share of conversations that break and the first-break turn with the previous kept state.